**Clangd LSP plugin for Claude Code: any prerequisites? My team is on Mac, Ubuntu and Windows.**

One is listed: the Clangd LSP plugin requires clangd, the official LLVM/Clang language server, to be installed on the user's system. The marketplace listing gives a different command for each platform.

On macOS:

```
brew install llvm
```

On Ubuntu/Debian:

```
apt install clangd
```

On Windows:

```
winget install LLVM.LLVM
```

The package name differs across the three, since only the Ubuntu/Debian command names clangd directly. With clangd and the plugin both installed, the language server activates automatically when C or C++ files are opened.